**I manage several Customer.io workspaces. What stops Claude from changing the wrong one?**

The Customer.io connector's listing in the Claude marketplace describes two checks. Before any write or delete, Claude names the account and workspace it will change and waits for your yes. The server then acts as a second check: it refuses a call whose names don't match. For writes there is one more option, since they can be previewed with a dry run first. The confirmation step covers operations that change or remove data, which go through the `cio_write_api` and `cio_delete_api` tools, while reads use a separate tool, `cio_read_api`.